An amateur-astronomy planner on `claude-mythos-5-1` builds observing schedules over many nights. Its author needs to shorten the history but assumes any shortening will spoil the reasoning attached to the latest few turns.

The worry has a basis. `claude-mythos-5-1` has preserved thinking: a prefix check compares each earlier thinking block with the conversation that produced it, and a summary replaces part of that conversation. The check does accept one kind of swap, which is a summary the API wrote.

So the planner should use compaction on the Claude API (beta header `compact-2026-09-04`) and send the returned block followed by the recent turns. Their thinking can then stay valid, provided each compaction ran on a model with preserved thinking, the turns directly follow the summarized messages unchanged, and `system` and `tools` hold still. A summary written by the app's own code makes thinking in the turns kept after it fail the check.